Subtotal: For Brands, listed among the plugins in the Claude marketplace, does more than answer questions about the verified purchases that customers share with a brand. It also lets a user manage several parts of a Subtotal account: product groups, Link tokens, webhooks, flows and team invites. In addition, a user can disconnect a connection through the plugin.